Approval alone won't do, and accepted terms alone won't either. If you offer Enterprise Frontier Safeguards (EFS) to customers on Claude Models on Google Cloud (Anthropic managed) or Claude Platform on AWS and want to fetch the onboarding file by API, make the call from an organization on Claude Platform that has both been approved to offer EFS and accepted the EFS terms. That file is the EFS eligibility list.